At a whiteboard, a backend engineer named Tomás is sketching a support assistant built on Claude. The assistant needs data from two outside services, and he cannot decide where the arrows go. Does his application sit in the middle, or off to one side?

The basic architecture of Model Context Protocol (MCP), a communication layer that gives Claude context and tools, settles the drawing. Tomás's own server acts as the MCP Client. It connects to one or more MCP Servers, each of which is an interface to an outside service. The same server of his also exchanges messages with Claude. His sketch therefore has his server in the center, a two-way arrow to Claude, and a connection to each of two MCP Servers. From each MCP Server, one more arrow leads to the outside service that it calls.